`items.period_to_date_spend`, in the Anthropic Terraform provider's `anthropic_effective_spend_limits` data source, is the member's spend so far in the current period. The value is a non-negative decimal string in the minor unit of `currency`, so cents for USD. Since metered usage is not rounded to whole cents, it may carry fractional minor units up to three decimal places, as in `"12050.5"`. When the spend reading is temporarily unavailable, it reads as `"0"`.

```hcl
data "anthropic_effective_spend_limits" "all" {}

output "spend" {
  value = [for row in data.anthropic_effective_spend_limits.all.items : row.period_to_date_spend]
}
```